**When a memory store attaches to a session**

A memory store in Claude Managed Agents, the persistent filesystem an agent reads and writes across sessions, attaches at session-create time. The "Agents that remember" workshop (Code with Claude 2026) notes that there is no in-place swap on a running session. As a result, "replacing" an old store with the one written by a dream means creating the next session so that it points at the new store instead of the old. In the workshop's variables, that is `$MEM_OUT` in place of `$MEM`.